Searching autocomplete for something like "approve" and something like "reply", the developer of a meal-kit service finds neither. His agent swaps ingredients in a customer's box, and he expects one method for passing along a yes or no and another for returning what his function did.

Managed Agents in Anthropic's Python SDK uses the same method for both: `client.beta.sessions.events.send`. It takes the session ID, either positionally or as `session_id=`, and an `events` list of dictionaries. A tool confirmation (the approval decision) and a custom tool result (the output of a client-run tool) differ in the dictionary that is sent.

```python
client.beta.sessions.events.send(
    session.id,
    events=[{"type": "user.tool_confirmation",
             "tool_use_id": event.id, "result": "allow"}],
)
client.beta.sessions.events.send(
    session_id=session.id,
    events=[{"type": "user.custom_tool_result",
             "custom_tool_use_id": event.id,
             "content": [{"type": "text", "text": "Swapped cod for tofu."}]}],
)
```

Here `event` is the `agent.custom_tool_use` event being answered.